**New to MCP here. My elicitation form needs "pick one size" and also "pick any toppings you like". Are those the same kind of field?**

They are two kinds under SEP-1330, the Model Context Protocol (MCP) proposal created on 2025-08-11. It separated single-select enums from multi-select enums. A single-select schema is for a question where only one value can be chosen, like your size field. A multi-select schema is for a question where more than one value can be chosen, like your toppings. In a user interface, the first corresponds to radio buttons and the second to checkboxes. The proposal added the multi-select form because letting a user choose several entries is a common pattern. SEP-1330 records the accepted design only, so confirm details in the current MCP specification.